Dana is a blind software developer who uses Claude Code in its screen reader mode. When Claude Code stops to ask her permission for something, picking one of the listed choices sometimes doesn't say everything she means, and she wants to attach a few words of her own to the answer. As of the week of December 14–18, 2026, screen reader mode lets her add a note when she answers a permission prompt. The order of the steps matters: she first selects an option in the prompt and then presses Tab to add the note. Anthropic listed the change among the developer updates in its changelog post dated Dec 19, 2026.